A systems integrator for a hotel group is adding a step that asks Zoom Virtual Agent to sync its knowledge content and then checks on the sync. Since the first endpoint is named "Create sync request", she pencils in a write permission. The granular OAuth scopes reference in the partner-built Zoom plugin's oauth skill (anthropics/knowledge-work-plugins) corrects her: that endpoint is listed with an update scope, not a write scope. Both knowledge management sync endpoints are also listed only in the `:admin` form:

```
Get sync              zva:read:km_kb:admin
Create sync request   zva:update:km_kb:admin
```

This differs from the article endpoints in the same Knowledge Management group, which list a plain scope alongside the `:admin` one and where "Create article" does use `write`. She replaces her guess with the two exact strings above.